**Claude Desktop log folder on each operating system**

*My team debugs the same Model Context Protocol (MCP) server on three different machines: a MacBook, a Windows laptop and a Linux box. I keep hunting around for Claude Desktop's logs. Which folder does each one use?*

The location depends on the operating system that Claude Desktop runs on:

- On macOS, Claude Desktop writes log files to `~/Library/Logs/Claude`.
- On Windows, they go to `%APPDATA%\Claude\logs`.
- On Linux, look in `~/.config/Claude/logs`.

Note the shape of the macOS path: it ends in `Claude` inside `Library/Logs`, while the Windows and Linux paths end in a `logs` subfolder inside a `Claude` folder. For MCP debugging, the files to read in each folder match the pattern `mcp*.log`.